Alert fatigue has set in for Owen. His keyword rules fire whenever someone mentions "password" to Claude, and nearly every hit turns out to be an employee drafting a help article.

Dash Security, a Claude Compliance API integration, provides real-time, intent-aware monitoring and policy enforcement over Claude Enterprise conversations. It detects sensitive-data exposure, prompt injection and risky behavior. By extracting conversational intent, Dash understands what users are actually doing with AI and distinguishes real threats from false positives and benign activity, which is the distinction Owen's keyword rules miss.

The integration works on Claude Enterprise conversations; the Compliance API does not provide prompts or model responses for Claude Platform. Owen asks his Primary Owner, the only role able to enable the API, to switch it on. Once an access key exists, he uses the Dash Security setup guide.